**Is there any case where the On-Call Kit holds a credential that isn't read-only?**

There is one. Under the `STACK.md` template in Anthropic's On-Call Kit (anthropics/oncall-kit), if `ONCALL.md` records the opt-in alert-editor extension, the `metrics`/alerting binding may carry a credential for creating rules, and that credential is additive-only. The template calls this the sole permitted exception to its rule that bindings, the links between capabilities and connected tools, stay read-only. `STACK.md` keeps a record of the choice through this placeholder:

```
{{not opted in / opted in on {{date}}, credential: {{name}}}}
```

The generated file therefore shows whether the team opted in and, if it did, on what date and under which credential name.